The doc-coauthoring skill in Anthropic's anthropics/skills repository lists three conditions under which Claude should offer its structured document-writing workflow. The first is a user mentioning the writing of documentation, with phrases such as "write a doc", "draft a proposal", "create a spec" or "write up". The second is a user naming a specific doc type: "PRD", "design doc", "decision doc" or "RFC". The third is broader and applies when the user seems to be starting a substantial writing task.